Two conditions stand between a pause and a fresh retention count on self-hosted Claude Managed Agents running on Kubernetes. The pause must have been recorded by the dispatcher, which checks at 5-minute intervals. The dispatcher in turn records pauses only while the retention setting is greater than `0`. Without a recorded pause the day count doesn't go back to zero, and idle time can keep counting against a session's `/workspace` volume. The setting in question is `dispatcher.retentionDays`.